During initialization, the clinical-trial-protocol skill in Anthropic's anthropics/healthcare repository on GitHub lets a user upload a custom protocol template or skip that option, and the choice has to be saved. A true-or-false flag, `provided`, captures it, while `file_path`, `file_name` and `notes` hold the template's full path, original filename and any notes on where it came from. Skipping the upload makes `provided` equal `false` and leaves out both `file_path` and `file_name`. Together these four fields form the `user_provided_template` object in `intervention_metadata.json`.